A developer at a lecture-capture startup pulls sound, picture, captions and slides from Zoom classes. When the video feed hiccups, she doesn't want the captions to go down with it.

Split Mode fits that goal, and it is the Zoom RTMS connection mode recommended by the partner-built Zoom plugin's RTMS connection architecture reference in anthropics/knowledge-work-plugins. In Split Mode, each media type gets its own dedicated WebSocket. Alongside the signaling WebSocket, which handles control, her server would hold an audio socket, a video socket, a transcript socket and a screen share socket.

The reference lists three advantages: independent reconnection per media type, better reliability and fault isolation. If the video socket closes, she reconnects that one alone. RTMS does not auto-reconnect, so she has to write the reconnection logic herself. The alternative, Unified Mode, puts all media types on one WebSocket.